**After years of building DCFs, I'm curious why Anthropic's initiating-coverage skill bothers with three valuation methods. What does each add?**

Each method answers a different question about value. The valuation-methodologies reference of the initiating-coverage skill, in the equity-research plugin of the anthropics/financial-services repository, concludes that using all three provides a robust framework for determining fair value. Discounted cash flow (DCF) provides intrinsic value based on fundamentals. Trading comps reflect current market valuation. Precedent transactions indicate M&A value and the control premium, the excess of an offer price over the target's unaffected stock price. The reference says the key is to understand the assumptions driving each method and to present a well-reasoned valuation range that considers multiple scenarios and methodologies.